The error dashboard for a military-history research tool shows zero failures, yet users report that some questions go unanswered. The tool calls Claude Fable 5.2 over raw HTTP and counts a call as failed only when the status code is bad.

Status codes miss this case. On `claude-fable-5-2`, safety classifiers may decline a request, and the Claude API reports the decline as HTTP 200 with `stop_reason: "refusal"`. The script has to read the body:

```bash
stop_reason=$(echo "$response" | jq -r '.stop_reason')
```

Nothing rescues the request automatically, because refusal fallbacks, which re-run a declined request on another model within the same call, are opt-in. A request without the `fallbacks` parameter simply stops. Opting in takes that parameter plus a beta header such as `anthropic-beta: server-side-fallback-2026-07-01`. The Batches API rejects the parameter, and Amazon Bedrock, Vertex AI and Microsoft Foundry don't offer it.